A Windows developer lets Claude Code accept edits on a web project that has a `.husky` folder, and he uses the PowerShell tool daily. After an update, a DNS lookup of cached entries that used to run straight away is no longer waved through, and he wants to know why.

Claude Code 2.1.90, from April 1, 2026, tightened three things. It removed `Get-DnsClientCache` and `ipconfig /displaydns` from auto-allow, with DNS cache privacy as the stated reason, which explains his symptom. It added `.husky` to the protected directories in acceptEdits mode. It also hardened the PowerShell tool's permission checks, fixing a bypass through a trailing `&` background job, a debugger hang from `-ErrorAction Break`, an archive-extraction TOCTOU problem, and deny-rule degradation in the parse-fail fallback.